**Looking up YouTrack projects, people and groups with Claude**

When Claude needs to look up a project in YouTrack, it has `find_projects` and `get_project`. For people, `find_user` finds a user and `get_current_user` gets the current one. Groups are located with `find_user_groups`, and a group's members are retrieved with `get_user_group_members`. These six lookup tools are supplied by the YouTrack plugin for Claude, found in the Claude marketplace.